**Key registration worked earlier, and now the next call gets a 401**

This pattern points to the short life of the admin token used while a platform sets up Enterprise Frontier Safeguards (EFS, beta) for Claude on Google Cloud. Switching to a Console Admin API key won't help, since that credential can't save buckets or keys. The session originally began with `unset ANTHROPIC_API_KEY` and `ant auth login --profile admin --admin`. The fix is to repeat the third command of that sign-in, which has the `ant` CLI print an access token into `ANTHROPIC_AUTH_TOKEN`:

```bash
export ANTHROPIC_AUTH_TOKEN=$(ant auth print-credentials \
  --profile admin --access-token)
```